`computer_20251124` is a computer use tool version that works with Claude Haiku 5.5 on Amazon Bedrock, where it serves as an additional option. The general migration rule is different: code that names `computer_20250124` gets an error from Claude Haiku 5.5 and must replace it with `computer_toolset_20260801`. Developers on Amazon Bedrock can choose between `computer_toolset_20260801` and `computer_20251124`.